**A "no" from Claude Code in WSL is asked about again**

When Claude Code in a WSL (Windows Subsystem for Linux) Code session reports that it doesn't apply the organization's Claude Desktop policy values, that first answer isn't treated as final. Claude Desktop puts the same question to Claude Code after every turn of the session. The condition for this per-turn recheck is a "no" answer, and the version that provides it is Claude Desktop 19.56994.0 or later.